**Adspirer Ads & Performance Marketing Agent: an introduction**

The Claude marketplace on claude.com lists a plugin called the Adspirer Ads & Performance Marketing Agent. Its listing describes it as a PPC, paid social and retail media agent. PPC stands for pay-per-click advertising, paid social means paid ads on social networks, and retail media means ads bought on a retailer's own platform. The stated scope is ad management, optimization and reporting across Google Ads, Meta, TikTok Ads, LinkedIn, Amazon, Bing, Walmart and ChatGPT Ads, plus GA4 (Google Analytics) and Search Console.

The listing assigns the agent four jobs in the life of a campaign: planning, launching, managing and optimizing. It says Adspirer does these across every major ad platform as a performance marketing and paid media agent, and that it reports on all of those platforms in one place.

Conversation is the working method. The listing's phrase is "Create campaigns through conversation, not dashboards." A marketer states an objective, and the agent turns it into well-structured campaigns. The example given is "more demos under a $50 cost-per-lead", a goal that names both the result wanted and a ceiling on what each lead may cost.

Responsibility is divided between the person and the agent. According to the listing, the user sets the strategy and approves the moves. One concrete safeguard supports this arrangement: new campaigns start paused, so nothing goes live without the user.